`client.beta.sessions.list` in the Python SDK gives a safe way to read session status while an agent is paused on a self-hosted Claude Managed Agents server:

```python
client = Anthropic()

agent = client.beta.agents.retrieve("agent_local_011CYm1BLqPXpQRk5khsSXrs")
for session in client.beta.sessions.list(agent_id=agent.id, include_archived=True):
    print(session.id, session.environment_id, session.status)
```

Care is needed because, during the pause, every session that hasn't ended returns `status` (`Status` in C# and Go) as an object like the agent's status instead of a string. The C#, Java, PHP, Ruby and Rust SDKs can throw when code reads that value. Only an administrator gets the full list of sessions.